**Two 2027 dates for SSH hosts used from Claude Desktop**

February 1, 2027 was announced as the point from which `ecdh-sha2-nistp256` and `curve25519-sha256` may be dropped by the SSH client built into Claude Desktop, the client used on some Windows computers. An earlier date, January 4, 2027, concerned hosts that need a DSA key or offer no key exchange other than `diffie-hellman-*`: Claude may not connect to them from that day. Both warnings came from the Code tab deprecation of older SSH methods in v19.39161.1 (2026-12-17).